`auth.server/authorizer@v1` appears in the settings of a self-hosted Claude Managed Agents deployment whose own authorization service controls access instead of the built-in roles. The old release accepts only this version, but release 0.20.0 doesn't start with it. When upgrading, change it to `auth.server/authorizer@v2` in the new release's settings, which are under `server.config` on Kubernetes. Leave the old release's files at `@v1`.